A travel agent is checking an airline's long public page of passenger rules. A client has asked only about bringing a bicycle, and the agent would like to hand a language model that part alone, without the paragraphs on seating, meals and refunds.

The Page2AI plugin, listed in the Claude marketplace, has an option for this. Page2AI converts a public web page URL to clean Markdown for LLM context, the text that a large language model is given to work from. Along with the URL, it accepts a query. When a query is passed, Page2AI returns only the sections of the page that match it. The agent gives the airline page's address together with a query about bicycles, and the result is limited to the matching sections, so the rest of the page stays out of what the model reads.